**Q: Any concrete before-and-after numbers from Jamf on drafting internal communications with Claude?**

Melissa Dunham, Senior Director of Information Technology at Jamf, gave one in Anthropic's Jamf case study. "When Jamf changed its hardware refresh cycle policy, the full communications package was drafted, reviewed, and finalized in about four hours," she said. "Previously, that scope would have required two to three business days." Dunham also said the output quality was high enough that the review cycle dropped from three rounds to one. The case study uses the example to show that time compression at Jamf appeared in routine drafting as well as in building custom tools.